**Agent Sandbox controller: a prerequisite of cma-sandboxes**

The Agent Sandbox controller and its resource types are not part of the `cma-sandboxes` Helm chart in anthropics/anthropic-cli. An operator has to put them on the Kubernetes cluster before installing the chart. There are two ways to supply them: the GKE add-on, or the upstream controller together with its extensions. The chart then installs its own SandboxTemplate and SandboxWarmPool objects.